**Q: Our Claude agent's users kick off a request and only care about the final answer. A colleague insists we optimize how fast the first words appear. Who's right?**

For a chat or agent whose user wants the finished result, the wait that usually matters is the whole task's time. The matching metric is time to last token (TTLT): how long until the full task is finished, including every model call and tool run.

Your colleague's metric, time to first visible output, usually matters for a voice turn or a chat that streams, where someone follows the response as it arrives. The `/claude-api latency-optimize` workflow uses the whole task's time as its default for applications like yours, states that as an assumption, and follows your choice if you name a different metric.